The risk-reward scatter is a chart that Claude can produce in a Claude.ai chat when someone asks to see the tradeoffs among grant options. It appears as part of Claude's answer and plots each funder as a point, setting the chance of winning against the size of the award. Its filters act on the chart and the accompanying table together, so narrowing one narrows the other. It can also include buttons that convert the picture into a ranked shortlist of grants.